**Q: Can something Claude builds for me actually pull in my Asana tasks, or is it stuck with whatever I paste into the chat?**

It can work with Asana directly. A Claude artifact (a document, dashboard, small interactive tool, or similar item that opens beside your conversation) can connect to the apps you've connected to Claude. That access goes both ways: the artifact can read from and write to tools like Asana, Google Calendar, and Slack. Any custom connectors you've set up are available to artifacts too.

Check your plan and platform first. Connecting apps to an artifact is available on Pro, Max, Ultra, Team, and Enterprise plans, on Claude on web and desktop. The Free plan lets you create artifacts in a chat but doesn't include app connections for them.